**What kind of refusal caused the switch?**

*A fallback model answered a prompt that looked harmless to me. Does the Claude API say what the first model objected to?*

It reports the category. With server-side fallback (beta, `server-side-fallback-2026-07-01`), the API retries a refused request on another model, and the response's `fallback` blocks give the category of each refusal. Go through those blocks to see which kind of refusal led to each handoff. For the sequence of models that ran, use `usage.iterations` instead.

Some turns have no `fallback` block even though the fallback model answered. In that case sticky routing sent the turn straight to the fallback model, so no model declined and there's no refusal to categorize. You can identify such a turn by its `fallback_message` entry.